A small agency maintains a contract-drafting assistant that was wired up months ago with the model string `claude-fable-5-1`. A new hire inherits the code and wants to know whether that string still works and whether it points at the newest model in its family.

The string is the Claude API model ID of Claude Fable 5.1, which was released on September 1, 2026. The model is still available, so the assistant can keep sending requests to it. It is now labelled a legacy model, however, and the current Fable model is Claude Fable 5.2. Anthropic's advice to anyone on Claude Fable 5.1 is to consider migrating to Claude Fable 5.2. A migration guide covers what changes when moving from 5.1 to 5.2, and the new hire can read it before deciding when to switch the assistant over.